**Where Connectors and Skills are enabled for Claude for M365**

Connectors (links to external tools) and Skills (reusable task recipes) work the same way across Claude for Excel, Claude for PowerPoint, Claude for Word, and Claude for Outlook. For a user who signs in directly with a Claude account, the place to enable both is Claude settings. That applies to direct sign-in only. On a third-party platform such as Amazon Bedrock or Microsoft Foundry, an admin configures the connectors, and Skills from Claude settings aren't available.